Two snippets in a recycling depot's repository connect to the same internal Model Context Protocol (MCP) server, but one spells the function `streamablehttp_client` and the other `streamable_http_client`. The developer, who is wrapping the server's weighbridge tools as custom tools for a Claude Managed Agents (beta) self-hosted sandbox, suspects a typo.

Both spellings are real; they come from different releases of the Python `mcp` package. Version 1.24 renamed `streamablehttp_client` to `streamable_http_client`. The import below therefore requires `mcp` 1.24 or later:

```python
from mcp.client.streamable_http import streamable_http_client
```

The script that declares the tools on the agent and the worker that serves them both use this import, so each environment needs the version floor:

```bash
pip install "anthropic[mcp]" "mcp>=1.24"
```